# Retrospective: seventy insurance claims and a roster that hit the thread ceiling

**Context.** Our claims-summary agent runs on Claude Managed Agents (beta) with the `multiagent_20261001` type. It began with a roster, which is the list of agents in `subagents.predefined_agents`, and with `workflows` set to `{"type": "disabled"}`.

**Why the roster was right at first.** Early jobs held about a dozen claims. A roster suits well-scoped tasks handed to cheaper workers, or to specialists that carry their own system prompts and tools. Each of our workers ran in its own session thread, and we could list and stream those threads while debugging.

**What changed.** Month-end jobs grew to seventy claims, one delegated piece per claim. A session holds no more than 25 child threads at once, so a roster can only get through seventy pieces in batches. Any task with more pieces than that limit always calls for a dynamic workflow run.

**The fix.** A workflow is a program the agent writes to run many agents in phases, and the server executes it in the background as a run. The feature targets work with many pieces, parallel work, and long tasks that should finish sooner. The new configuration spells the setting out, even though enabled is the default on this type:

```json
{"type": "multiagent_20261001", "workflows": {"type": "enabled"}}
```

We also added a `system` prompt line telling the agent that month-end jobs call for a run, because the agent starts a run when its prompt says the task needs one. We can follow a run by its phases and read each of its threads.

**Follow-up.** Every agent in a run consumes tokens, so sessions now carry a budget. Its amount is in cents: "500" means $5.

**Platform note.** On Amazon Bedrock, `multiagent` accepts only the older `coordinator` type, which cannot start workflow runs.